**I have a long prompt for funding searches that I dig up and paste into Claude over and over. Should I just drop it into my instructions in Settings?**

You could, but it has a cost. Instructions in Settings are added to every chat, whether or not that chat needs them, so your funding prompt would come along on unrelated conversations too. Pasting by hand avoids that, but you have to find the prompt each time. A skill solves both problems. A skill is a folder of written instructions, and Claude reads those instructions in full only when a job calls for them. Turn the funding search prompt into a skill and you stop pasting it without loading it into every chat.